**`CLAUDE.md` and `/code-review`**

`CLAUDE.md` is followed by the review that Claude Code's `/code-review` command runs. This holds in an interactive session, and it holds equally in a non-interactive `-p` run. The connection shows up in the findings: code that breaks a `CLAUDE.md` rule falls under Nit, the least severe of the review's three severity levels, which covers minor issues worth fixing.